**Steadybit connector: execution and metric tools**

The Steadybit connector gives Claude nine tools that deal with executions of chaos experiments and with metrics on the Steadybit platform:

```
analyze_execution
cancel_execution
get_execution
get_execution_artifact
get_execution_log
get_execution_metric
get_execution_report
list_execution_metrics
list_metric_label_values
```

Five of the names begin with `get_execution`, two begin with `list_`, and the remaining two are `analyze_execution` and `cancel_execution`.